**How near to English does Claude get in Arabic, Hindi and Bengali?**

On zero-shot Global-MMLU, a 42-language extension of the MMLU test set, each score is a percentage of the same model's English result, measured with adaptive thinking at `max` effort. Claude Fable 5.2 reaches 99.6% in Arabic, 99.4% in Hindi and 99.2% in Bengali. Claude Opus 5.6 scores 99.2%, 99.2% and 98.8% in that order. Claude Sonnet 5.6 scores 98.7%, 98.8% and 98.0%, and Claude Haiku 5.5 scores 96.6%, 96.6% and 95.4%. Differences under about 1 percentage point are measurement noise; among these three languages, only Haiku 5.5's 1.2-point Bengali gap exceeds that. Because every model has its own English baseline, the figures don't rank the models.